Inadequate summaries are worth saving if you plan to retrain Claude on legal material. Keep the one that dropped a critical clause, the one that misunderstood the surrounding context, and the one whose legal terms were unsuitable. Together, such failures become the examples in your training dataset. Collecting them is the error identification step, the first stage of fine-tuning Claude on a custom dataset, which is possible only through Amazon Bedrock at present.